**Lab exercise: take inventory of a Managed Agents cloud sandbox**

*Purpose.* Have an agent confirm which utilities a `cloud` environment of Claude Managed Agents (beta) provides. Any supported model can be assigned to the agent: `claude-haiku-4-5-20251001`, `claude-haiku-5-5`, `claude-sonnet-4-6`, `claude-sonnet-5`, `claude-sonnet-5-5`, `claude-sonnet-5-6`, `claude-opus-4-5-20251101`, `claude-opus-4-6`, `claude-opus-4-7`, `claude-opus-4-8`, `claude-opus-5`, `claude-opus-5-5`, `claude-opus-5-6`, `claude-mythos-preview`, `claude-mythos-5`, `claude-mythos-5-1`, `claude-mythos-5-2`, `claude-fable-5`, `claude-fable-5-1` or `claude-fable-5-2`.

*Script.*

```bash
for tool in git curl wget jq yq tar zip unzip tmux \
            make cmake docker rg \
            sed awk grep vim nano diff patch \
            ffmpeg convert identify pandoc \
            pdftotext pdftoppm qpdf tesseract \
            pdflatex xelatex latexmk; do
  command -v "$tool" || echo "not on PATH: $tool"
done
echo "$PLAYWRIGHT_BROWSERS_PATH"
ls /opt/pw-browsers/chromium
```

*Questions and answers.*

1. **Why is Chromium checked with `ls` instead of inside the loop?** It is not on `PATH`. Its location is `/opt/pw-browsers/chromium`. The `echo` line prints `/opt/pw-browsers`, the value that lets the pre-installed Playwright browser-automation packages find Chromium unconfigured. The Python package belongs to `python3`.
2. **Which entry deserves caution?** `docker`, whose availability is limited.
3. **Which commands serve PDF and print work?** `pdftotext` and `pdftoppm` come from Poppler, `qpdf` also processes PDFs, and `pdflatex`, `xelatex` and `latexmk` are TeX Live typesetting commands. `tesseract` recognizes text in images and ships with English language data.
4. **Which commands convert media and documents?** `ffmpeg` handles audio and video, ImageMagick's `convert` and `identify` handle images, and `pandoc` converts documents.
5. **What installed converter does the loop omit?** LibreOffice, which runs headless and converts Office documents.